MCP tool results, the values a server's tools return, flow into the chat transcript. The `build-mcpb` security reference in Anthropic's `mcp-server-dev` plugin spells out the consequence for local servers: anything a tool returns can be seen by the user and by any log export. Its instruction, listed among the rules for handling secrets, is to redact sensitive data before returning a result.